The install scope check is part of the `cold-start-interview` skill in the `product-legal` plugin of Anthropic's anthropics/claude-for-legal repository. Before the orientation, if the working directory is inside a project rather than the user's home directory, Claude warns once that the plugin may be project-scoped and so can only read files in that directory. Claude then asks the user to choose: continue with project scope and move files into the folder, or pause and reinstall user-scoped as described in QUICKSTART.md. When the working directory is the home directory, the check is skipped silently.